**Lead with what works now**

A Skill author describing a service that has two API versions should put only the working method at the front, for example the v2 endpoint `api.example.com/v2/messages` under a "Current method" heading. The alternative, telling Claude to use the old API before August 2025 and the new API after it, builds in a statement that is bound to go stale. For Agent Skills on Claude Platform, which are instructions that Claude reads when they become relevant, this content guideline is known as avoiding time-sensitive information.